**Checks that precede a hand-started release**

Python 3.10–3.13 is the range on which the full test suite runs before a hand-started release of the Claude Agent SDK for Python proceeds, and lint checks run as well. Once these pass, control moves to `build-and-publish.yml`. That reusable workflow first checks the version, and afterward handles the build, the publishing, the push, the tag and the GitHub Release. Tests and lint followed by that call form the manual release workflow of the claude-agent-sdk-python repository.